**No `pyproject.toml` here. Pytest settings live in `tox.ini`, with options already in `addopts`. How do I wire in the httpx alias plugin for `anthropic` Python SDK 1.x?**

`tox.ini` is fine: it, `pytest.ini` and `setup.cfg` work the same way as `pyproject.toml`. The plugin is a small module, `tests/_alias_httpx.py`, that aliases `httpx` to `httpx2` so tools like `respx` see SDK 1.x traffic:

```python
import httpx2

httpx2.alias_httpx()
```

In `pyproject.toml` form, the settings to carry over are:

```toml
[tool.pytest.ini_options]
addopts = "-p tests._alias_httpx"
pythonpath = ["."]
```

Because your `addopts` is already populated, merge `-p tests._alias_httpx` into the current value and keep your existing options alongside it. Do not overwrite the line with the snippet above.